# Who sees the data: security review of third-party MCP servers

An MCP server is software that gives a Claude session access to another system. When its author is a community or third party and not the system's vendor, the Claude for Manufacturing plugin's custom-connector skill places it on Tier 2 of a seven-tier access ladder. Using it saves build time, but it will handle the customer's production data, and so the ladder asks for "a real security review, not a glance."

The review has seven checks. Two concern provenance: who publishes and maintains the server and when it last changed, and what its licence and dependencies are. The remaining five concern how it operates and who is accountable for it. Any check the listing does not address is recorded as *not found*.

Hosting determines visibility. A server may run on the customer's machine, on the customer's server or in the publisher's cloud, and that placement decides who sees the data. Transport determines availability. The evaluation notes whether the server is remote or uses local `stdio`, because a `stdio` server is reachable from the session only while the machine running it is switched on.

Read-only status has to be enforced at the credential. The words "read-only" in a listing restrict nothing, so the server is given an account that can only read. If listings contradict themselves on the point, the reviewer assumes the server can write.

Scope and destination can disqualify a candidate. The evaluation records what scope the server requests and where it sends data, and "a server that phones anywhere but the system is out."

The last check assigns accountability. Before the server is wired in, a named role at the customer has to own the security review.